**Fast mode and Priority Tier with Claude Fable 5.2 and Claude Mythos 5.2**

*Fable 5.2: fast mode? Priority Tier? And can my Managed Agents config keep its speed setting?*

Fast mode works with both Claude Fable 5.2 and Claude Mythos 5.2 in Messages API requests. Check each model's fast mode platform availability before relying on it.

Claude Managed Agents is handled differently. If your agent's `model` object contains `speed: "fast"`, delete that setting when you move the agent to one of these models. Messages API support for fast mode is no reason to carry the setting over in an agent.

As for Priority Tier, the answer is no for both: Claude Fable 5.2 isn't supported there, and neither is Claude Mythos 5.2.